Two friends compare notes over lunch. Priya, who works at a design studio on Claude's Team plan, has been making short animated explainers with Claude. Owen, an analyst at an insurer on the Enterprise plan, can't find the option and wonders whether he has done something wrong.

The likely explanation is the plan default. The feature Priya uses is Claude Motion, which turns content into short animations and is offered in beta on Team and Enterprise plans. Team organizations get it switched on by default, so Priya needed no setup. Enterprise organizations start with it off, and it stays off until an owner enables it.

Owen's next step is to ask an owner of his organization to open **Organization settings > Artifacts** and turn Claude Motion on.